After a network blip cuts off a Claude Managed Agents stream in the middle of a live preview, there is no way to ask for the incremental `event_delta` text that was missed. The finished events are recoverable, though. Any buffered event emitted while the client was away shows up in the session's event history. Opening a new stream first, then listing history to cover the gap, and skipping event IDs already seen restores those events. That overlap of stream and history is called the consolidation pattern.